A mobile game designer sees that average play time looks high, yet most players she talks to quit after a few minutes. She needs to know how the values are actually spread. The `/explore-data` skill in Anthropic's knowledge-work-plugins data analyst plugin tells Claude to characterize each numeric column's distribution using six shapes. Normal is bell-shaped, with mean and median close. Skewed right has a long tail of high values and is common for revenue and session duration. Skewed left has a long tail of low values and is less common. Bimodal has two peaks, suggesting two distinct populations. Power law means a few very large values and many small ones, common for user activity. Uniform means roughly equal frequency across the range, often synthetic or random. Her session data may be skewed right, and the skill flags extreme skew because it can affect averages.